**Two teammates, two processes that won't exit**

Ben on macOS and Farah on Windows both hit an unresponsive background service in Claude Code's agent view, the research-preview screen for background sessions. Each ran `claude daemon stop --any --keep-workers` to stop the supervisor, the process that runs those sessions, and in both cases the old process wasn't stopped.

Ben's output contained `is still running after SIGKILL`, a macOS and Linux message. He waits for the process to exit, and if it never does, he restarts his computer.

Farah's output contained `supervisor (pid=<pid>) is still running`, a Windows message. She ends the process using the ID shown:

```bash
taskkill /PID <pid>
```

Afterwards, each of them runs `claude agents` in the shell to start a new supervisor.